Light, as its listing in the Claude marketplace describes it, is a finance platform for companies. The listing names four areas that it covers: a company's spend, its bills, its cards and its accounting. Light appears in the marketplace as a connector under the tagline "Work with your Light finance data in Claude", so a company's Light users can reach that finance data from a Claude conversation.